Priya maintains the build pipeline at a logistics company and has just rebuilt the image her team's coding sessions run on. She wants her CI job to start one session on the new image and move on with an identifier in hand.

Claude Code's `--environment` flag does this for self-hosted environments, where cloud sessions run on a runner image you build and maintain. They are in public beta on Team and Enterprise plans. With the flag, the CLI creates the session on the named environment, prints the session ID and a link to the session, and exits. It doesn't wait for Claude's reply, so Priya's script has to read that separately.

```bash
claude -p "<prompt>" --environment <environment-id> --output-format json
```

She runs it from a git checkout, so the CLI detects the repository from the `origin` remote. The flag requires Claude Code v2.1.224 or later on the machine running the script.